# How to Triage a Failing Zoom OAuth Call

These steps follow the OAuth common-errors troubleshooting page of the partner-built Zoom plugin for Claude, which is published in Anthropic's knowledge-work-plugins repository on GitHub. Start by looking at what the failing request returned.

**1. The token call came back as HTML or a 404.** A token call is the request an app makes during token exchange. When its response is HTML or a 404, the plugin's guidance is to check the endpoint being called. Using the wrong endpoint is listed there as a high-frequency mistake.

**2. Compare each request with the URL for its job.** The plugin's troubleshooting page assigns one address to user consent and a different one to token exchange:

```
User consent:    https://zoom.us/oauth/authorize
Token exchange:  https://zoom.us/oauth/token
```

Suppose a developer's app sends users to `https://zoom.us/oauth/authorize` for consent, and the later token request fails with a 404. The developer should find the address that the token request actually uses and confirm that it matches the full `https://zoom.us/oauth/token`.

**3. The response carried a numeric error code.** Check whether the number falls within 4700-4741, which the troubleshooting page identifies as the range of common Zoom OAuth error codes. That page states only the range, so the meaning of a particular code has to be looked up elsewhere. The place it points to is the plugin's `references/oauth-errors.md` file, its complete error reference for OAuth.